# Pull request description: answer every tool call in our Claude scheduling agent

**Context.** Our agent uses the Anthropic Python SDK with `claude-opus-5-6`. It began as a copy of Ring 2 in Anthropic's tool-using agent tutorial: one tool, `create_calendar_event`, and a loop that handles one `tool_use` block (a request from Claude to run a tool) per response. That version passes `tool_choice={"type": "auto", "disable_parallel_tool_use": True}` on each request.

**Reason for the change.** We are adding a second tool. With several independent calls to make, `claude-opus-5-6` might put multiple `tool_use` blocks into one response. The old line picks out the first block and never looks at the others:

```python
tool_use = next(block for block in response.content if block.type == "tool_use")
```

**What this PR does.** It follows Ring 3 of the tutorial, which has two tools, omits `tool_choice` and processes all blocks. `run_tool` is our existing function that executes a tool by name and returns a dict.

```python
while response.stop_reason == "tool_use":
    tool_results = []
    for block in response.content:
        if block.type == "tool_use":
            result = run_tool(block.name, block.input)
            tool_results.append(
                {
                    "type": "tool_result",
                    "tool_use_id": block.id,
                    "content": json.dumps(result),
                }
            )

    messages.append({"role": "assistant", "content": response.content})
    messages.append({"role": "user", "content": tool_results})

    response = client.messages.create(
        model="claude-opus-5-6",
        max_tokens=1024,
        tools=tools,
        messages=messages,
    )
```

**Please verify in review.**

- `tool_results` is reset at the top of each pass, so it holds only the current response's results.
- The list ends up with exactly as many `tool_result` blocks as the response had `tool_use` blocks.
- All of those results travel in one user message, appended after the `for` loop finishes.
- Each `tool_use_id` comes from `block.id` of the call that produced the result.